# Worked example: asking members before Claude acts

An organization owner in Claude for Government wants members to see a prompt before Claude searches, fetches a page, or uses its shell tool. She opens Integrations on the admin portal's **Config** page and goes through five settings.

**Require approval for each search** needs no change. It is on by default and requires approval for every web search in Claude Desktop and Claude Code. Had it been off, each member would have chosen between approving searches individually and allowing them automatically.

She turns on **Require approval for each fetch**. Left at its default of off, it would let fetches in Chat and Cowork proceed with no prompt and leave Code sessions to Claude Code's usual permission rules. Members on Claude Desktop 5.11492.0 or later could still have set **Web fetch** to Always ask or Blocked for themselves.

Next she turns on **Require approval for each command**, which applies to Claude Desktop and Claude Code and starts off, a state in which commands can run without asking. Claude Desktop now asks the member before Claude uses its shell tool.

The two mode settings stay **Blocked**, their default:

- **Bypass-permissions mode** covers the mode that skips permission prompts, which Claude for Microsoft 365 calls **Skip all permissions**. It applies to Claude Desktop 1.46388.1 or later, to Claude Code where the agency has the **Claude Code** section, and to Claude for Microsoft 365 where the agency has the **Microsoft 365 features** card.
- **Auto mode** controls whether members can switch to Auto mode in Claude Code and Claude Desktop. It takes effect once the agency has the **Claude Code** section on the **Config** page.